A workshop volunteer is helping a table of attendees set up their pocket computers, and the laptops in front of her run three different operating systems. She wonders whether she needs separate instructions for each one and what to enter when a script needs to know where the device is connected.

One procedure covers the whole table. The m5-onboard skill, part of the cwc-makers plugin in the anthropics/claude-plugins-official repository, provisions M5Stack ESP32 devices and runs on macOS, Linux and Windows. The visible difference is the name of the serial port. pyserial, the Python serial library the scripts use, abstracts the lookup, but each operating system presents the name in its own form. The skill's instruction is to pass the port in whichever form `detect.py`, its port discovery and chip ID script, reports on that machine.